A freelance copywriter finishes blog posts for several clients and dreads the last chores: a headline for search results, a short page summary, and links to other pages on the same site. One client uses Conductor with Claude, and he wonders whether it has tools for these jobs.

The Conductor MCP server, a plugin in the Claude marketplace on claude.com, lists three tools named for them:

```
suggest_title_and_meta_descriptions
suggest_internal_links
update_draft_internal_links
```

The first name refers to titles and meta descriptions, and the other two refer to internal links. Conductor also lists four content profile tools, one each beginning with create, get, list and update:

```
create_content_profile
get_content_profile
list_content_profiles
update_content_profile
```

Only `list_content_profiles` uses the plural. All seven belong to the same server, which he can reach through the "Add to Claude" link on the Conductor page.